`name` is optional on a Claude Platform user profile, the record that attributes API traffic to one end customer, because Anthropic needs no identifying information for a user profile to be created or used. When the name can't be shared, omit it and send `external_user_details.name_hash`. Email works only in hashed form: there is no field for the address itself, so it goes in `external_user_details.email_hash`. A `POST /v1/user_profiles` body using both hashes looks like this:

```json
{
  "external_user_details": {
    "name_hash": "<hash you computed>",
    "email_hash": "<hash you computed>"
  }
}
```